`insertContentToMailActiveEditor` is a Zoom Apps SDK method that lets a mail plugin, an app running in the Zoom Mail tab, insert HTML into the active Zoom Mail composer. It takes an object with an `html` field, and that HTML must comply with Tiptap HTML specifications. In this example from the Zoom plugin for Claude's Zoom Mail reference, `sdk` is assigned from `window.zoomSdk`:

```javascript
await sdk.insertContentToMailActiveEditor({
  html: '<p>This content will be inserted into the email body.</p>'
});
```